Safety Cases access comes with any Console Admin API key created while the Safety Cases API is available to the Claude Console organization. Such a key can read that organization's Safety Cases and respond to them. The timing of creation is what decides it, and no option exists to leave the access out. For that reason, limit who can create Admin API keys and who holds them.